**Q: Exact IAM action and condition key names for blocking long-term bearer tokens on Amazon Bedrock?**

There is one pair for each Amazon Bedrock endpoint:

- **`bedrock-mantle`:** deny the action `bedrock-mantle:CallWithBearerToken`, with the condition key `bedrock-mantle:bearerTokenType`.
- **`bedrock-runtime`:** deny the action `bedrock:CallWithBearerToken`, with the condition key `bedrock:bearerTokenType`.

Watch the prefix on the second pair. Although the endpoint is named `bedrock-runtime`, its action and key start with plain `bedrock:`. A bearer token (AWS calls it an Amazon Bedrock API key) works on both endpoints, so include both pairs, each in its own Deny statement. Each statement uses `Resource` set to `*` and a `StringEquals` check that the condition key equals `LONG_TERM`.